**Why Claude Design output can look generic**

Designs that work but don't reflect the company's brand are what people get when they start using Claude Design before their organization has done its setup. The missing piece is the design system, which holds the brand, typography, color palette, and component patterns. Anthropic strongly recommends that Team and Enterprise organizations have an experienced designer build that system before they open access to more people.